**Q: Node service, Anthropic TypeScript SDK. Minimal skeleton for consuming a streamed tool runner?**

Create the runner with `stream: true`, then use two `for await` loops. The outer loop walks the runner and receives a `BetaMessageStream` for each turn. The inner loop walks that stream's events. The tool runner is a beta feature, so it sits under `client.beta.messages`. Below, `calculateSumTool` stands for a tool you've already defined with the SDK helpers.

```typescript
const client = new Anthropic();

const runner = client.beta.messages.toolRunner({
  model: "claude-opus-5-6",
  max_tokens: 1024,
  messages: [{ role: "user", content: "What is 15 + 27?" }],
  tools: [calculateSumTool],
  stream: true
});

for await (const messageStream of runner) {
  for await (const event of messageStream) {
    console.log("event:", event);
  }
  console.log("message:", await messageStream.finalMessage());
}

console.log(await runner);
```

The last line awaits the runner itself and logs the result.